Grace is rolling out Claude Enterprise at a landscaping supply company. Sales, warehouse, marketing and finance each need somewhat different tools, but nobody within a department needs tighter treatment than their colleagues. She wants the simplest way to sort people.

The pattern that fits is mirroring the company's org chart: one Claude group (a named set of members) per department or team. It suits an organization whose controls only need to vary by department rather than by risk, and the shape typically already exists in the identity provider that Claude syncs from. All later controls, such as surfaces, connectors, governance and caps, then land on department lines. The drawback is that a risk boundary cutting across departments has no group to attach to until one is added, so Grace would need a new group if such a boundary appears.